**"Claude says it answered, but I can't find the answer"**

Kenji, a hobbyist game developer, linked his Telegram bot to Claude Code and sent a question from his phone. At his desk, the terminal shows his question, a tool call and a short confirmation, "sent". The wording of Claude's answer is nowhere on the screen, and he suspects a bug.

Nothing is broken. Kenji is using a Claude Code channel, an MCP server that pushes events into a running session (channels are in research preview). Channels can be two-way, working like a chat bridge: Claude reads the event and replies back through the same channel.

When that happens, the terminal displays the inbound message, the tool call and the confirmation, but not the reply text. The actual reply appears on the other platform, so Kenji reads it in Telegram.